**My Agent SDK code checks for `Unknown command: /<name>` to catch typos in slash commands, but now I get a normal reply from Claude instead. What happened?**

That check relies on older behavior. Before Claude Code v2.1.274, a `/<name>` that matched nothing returned `Unknown command: /<name>` as the result, with no model turn. Now, when the name matches neither a command in the session nor a built-in Claude Code command, the query doesn't fail. Claude Code forwards the prompt to Claude as an ordinary message and adds a note saying the command didn't run. The query spends a model turn, and what you get back is Claude's reply. The `slash_commands` field of the Claude Agent SDK's `system/init` message shows which names the session offers.